**A correct date is not yet a reminder**

Suppose the date of a doctor's appointment "a week from Thursday" has been worked out correctly. Nothing has been scheduled at that point, because calculating a date and creating a reminder are separate steps, and Claude lacks any built-in way to perform the second one. For that reason, the Claude Academy course "Claude with Google Cloud's Vertex AI" adds a developer-built custom tool, "set a reminder", to its project.